**An alert goes quiet with no error**

Gabriel wrote a Ruby check that posts to his team's chat whenever a plugin's content scan reports exposed credentials. It compares the plugin field `content_scan.reason` with the string `credential-exposure`. Lately the alert never fires, and the logs show no exception.

The values were respelled. In version 2.21.0 of the Anthropic Ruby SDK (2026-12-14), `content_scan.reason` became an enum, a fixed set of values, and those values changed from kebab-case (hyphens) to snake_case (underscores):

```
old: credential-exposure
new: credential_exposure
```

Code that compares the old strings stops matching, with no error, which explains the silence. Gabriel searches his project for every comparison against `content_scan.reason`, since the respelling covers the field's values in general and `credential_exposure` is one example, and rewrites each hyphenated value with underscores.